**Q: deny vs mask for env vars in the Claude Code sandbox: what's the difference?**

Both are values of `mode` on an entry in `sandbox.credentials.envVars`, and they behave differently. With `"mode": "deny"`, Claude Code strips the variable from the environment it launches sandboxed commands with, so the command starts without it.

With `"mode": "mask"`, the variable is still there, but it holds a sentinel, a stand-in value generated per session. When the command makes an outbound request, the sandbox proxy swaps in the real value, which is why tools such as `gh` and `npm` can still authenticate.

Pick `deny` when sandboxed commands have no need for the secret, and `mask` when a tool still has to log in somewhere. Masking works only through the proxy, so it also needs `sandbox.network.tlsTerminate` set.